**Q: What is `onAppSignalPanelUpdated` in the Zoom Meeting SDK, and do I need it?**

On Windows, yes. `onAppSignalPanelUpdated` is a method of the `IMeetingServiceEvent` interface that fires when the app signal panel is updated, and it receives an `IMeetingAppSignalHandler*` parameter named `pHandler`. It sits in an `#if defined(WIN32)` block. The Windows Meeting SDK guide in the partner-built Zoom plugin, in Anthropic's `knowledge-work-plugins` repository, lists it as the ninth of the interface's 9 required methods: it is Windows-only and must be implemented on Windows.

```cpp
#if defined(WIN32)
    void onAppSignalPanelUpdated(IMeetingAppSignalHandler* pHandler) override;
#endif
```